`kubectl -n cma-server create configmap` is how a Kubernetes install of self-hosted Claude Managed Agents receives a private certificate authority, such as one that signed a Model Context Protocol (MCP) host's certificate. With the authority's certificate saved as `ca.pem`, the full command is:

```bash
kubectl -n cma-server create configmap cma-trusted-ca --from-file=ca.pem
```

Run it when `server.trustedCA.configMapName` isn't yet set in the server values file, and set that value to `cma-trusted-ca`. If the value is already set, add the certificate to the `ca.pem` of the ConfigMap it names instead.